`/video_management/channels/{channelId}/playlists` is the Zoom Video Management API path for the playlists of one channel, identified by `{channelId}`. It accepts three methods: GET lists the channel's playlists, POST adds playlists and DELETE deletes them. Although the path begins with a channel, the reference file in the Zoom plugin for Claude groups these operations under the Playlists tag.

```
GET    /video_management/channels/{channelId}/playlists   ListChannelPlaylists
POST   /video_management/channels/{channelId}/playlists   AddChannelPlaylists
DELETE /video_management/channels/{channelId}/playlists   DeleteChannelPlaylists
```